**Q: Security reviewer here. My understanding is that Claude Code can set up auth flows without putting secrets directly in the code. Correct?**

Yes, according to Anthropic. Its October 2025 article "How to integrate APIs seamlessly" says Claude Code handles OAuth2, JWT (JSON Web Token) validation and API key rotation without hardcoded credentials. It can suggest implementations that use environment variables and that match your existing secret management approach. Anthropic's sample requests show the range:

- "Build OAuth2 flow for Google Calendar with automatic token refresh"
- "Create rotating API key system for Twilio with monitoring"
- "Implement JWT validation for microservices"